**`always_allow`, `always_ask` and `auto` on a Managed Agents custom tool**

`always_allow`, `always_ask` and `auto` are the three options for `permission_policy` on a custom tool in Claude Managed Agents. A custom tool is one that your application executes, and each such tool holds its own policy, written next to `input_schema`. `always_allow` is the default.

```json
{
  "type": "custom",
  "name": "get_weather",
  "description": "Fetch current weather for a city.",
  "input_schema": {
    "type": "object",
    "properties": {
      "city": { "type": "string", "description": "City name" }
    },
    "required": ["city"]
  },
  "permission_policy": { "type": "auto" }
}
```